**Q: I assumed the Connectors directory in Claude only carried verified integrations. Is that still the case?**

That assumption is mistaken. The Claude Connectors directory lists two kinds of integrations that you can browse: verified integrations and community integrations. An entry appearing in the directory therefore doesn't by itself mean that it is one of the verified ones. The directory is in claude.ai at https://claude.ai/customize/connectors, and it is where you find connectors, the links that let Claude work with outside services. Google Calendar is added from there, for example: you select it, open its page, and choose **Connect**, **Connect to Claude**, or **Add**, depending on which button the page shows.